**Claude Design: what it makes**

Claude Design is Anthropic's tool for producing visual work by talking with Claude. A team describes what it needs in conversation, and Claude Design creates on-brand designs, prototypes, and interactive microsites. The on-brand result depends on the organization having a design system (its brand, typography, color palette, and component patterns) set up first. Presentations now have a separate tool of their own, called Claude Slides.